A platform engineer at a retailer runs an LLM gateway and wants the Claude Office add-in to present each employee's Microsoft sign-in token to it. The claude-for-msft-365-install plugin treats this as gateway or bootstrap authentication, configured with the manifest keys `entra_scope` and `gateway_auth_source=entra`. The token must be audienced to a resource that the retailer controls, so the retailer's own Entra app has to expose one.

In the app registration he takes these steps:

1. Under *Expose an API*, set the Application ID URI to `api://<app-guid>`.
2. Choose *Add a scope*, for example `access_as_user`, with admin consent enabled.
3. Under *API permissions* → *My APIs*, add that scope as a delegated permission. When one app is both client and resource, this is the app's permission to itself.

He then grants admin consent for the tenant and sets `"accessTokenAcceptedVersion": 2` in the app Manifest.